**A quick lookup tool threw, and a finished build's output vanished with it. What went wrong in my Claude loop?**

The exception escaped the loop. With async tools on the Messages API, slow calls report late, and leaving at that moment loses both Claude's response and the late results already collected. Wrap the code that produces each non-`wait` call's first result, and turn the tool's error into a failed result with its type and message. In Python:

```python
for call in calls:
    if call.name != "wait":
        try:
            first_results.append(first_result(call.name, call.id, call.input))
        except Exception as error:
            first_results.append({"type": "tool_result", "tool_use_id": call.id,
                                  "content": f"{type(error).__name__}: {error}", "status": "failed"})
```

`first_result` is your function that runs a quick tool or starts a slow one. A name it doesn't recognize also gets `"status": "failed"`, with content such as `f"Unknown tool: {name}"`.